Billed spend below the cap is no sign that a Claude Managed Agents session paused too early. Take a company with negotiated rates that sets a $40.00 session budget, written as `"4000"` cents. The session pauses when its tokens, web searches and running time add up to $40.00 at public rates, even though the company may owe less under its contract. Discounts do not postpone the cap, because the budget is measured in list cost, which is not the contracted price.